In FDA-Clinical-Protocol-Template.md, part of the clinical-trial-protocol skill in Anthropic's anthropics/healthcare repository, an adverse event or suspected adverse reaction is "unexpected" when it is not listed in the Investigator's Brochure (IB), package insert or device labeling, or is not listed there at the specificity or severity that has been observed. A separate test applies if an IB is not required or available: the event is unexpected when it is not consistent with the risk information described in the protocol, as amended.